**Raise it or remove it?**

Getting budget-paused workflow runs moving again in Claude Managed Agents (beta) usually allows either choice: a higher budget or none at all. Removal becomes the sole option when a model without a list price figures in the session's usage. Neither choice restarts runs that an interrupt paused too. The session signals the pause as `idle`, paired with `requires_action` if a tool call is also pending and otherwise with `budget_reached`.